A city parking operator's appeals assistant has gone quiet: sessions still run, but the backend hears nothing about them. The developer wants a short list of causes to check.

For Claude Managed Agents webhooks (beta), Anthropic sets an endpoint to `disabled` automatically in three cases and records a machine-readable `disabled_reason`:

- The endpoint returned a `3xx`. This is immediate: `auto-disabled: endpoint URL returned a redirect (3xx)`.
- The URL resolved to a non-public IP address when Anthropic connected. This is also immediate: `auto-disabled: endpoint URL resolved to an invalid address`.
- Deliveries failed continuously for a sustained period: `auto-disabled after sustained delivery failures`.

All three can be reversed. The operator fixes the cause and re-enables the endpoint in the Claude Console, unless the endpoint was replaced with a new one. Events emitted during the disabled period are not replayed.